An app built on the TypeScript Agent SDK can read a session's initialization data in one object. That object always has `commands` (a `SlashCommand[]`), `agents` (an `AgentInfo[]`), `models` (a `ModelInfo[]`), `account` (an `AccountInfo`), the `output_style` string and the `available_output_styles` string array. It may also carry `fast_mode_state`, `fast_mode_disabled_reason`, `hooks_applied`, `sdk_mcp_manifests_parked` and `claude_code_version`, which the type declares optional. The method that supplies it is `initializationResult()`, and its return type is named `SDKControlInitializeResponse`.

```typescript
function styleChoices(init: SDKControlInitializeResponse): string[] {
  return init.available_output_styles;
}
```